**Old version as a cause of missing mod colors**

An old version is one reason that a Claude Code mod's colors fail to show in the Claude Desktop app's Code tab. Color mods require Claude Code v2.1.324 or later in the Code tab. The fix has three steps: update the Desktop app, restart it, and start a new local session in the Code tab. When Claude wrote the mod for you, ask for the mod again in that new session. The fix doesn't apply to a third-party provider on Claude Desktop v5.11492.5 or earlier, where the tab keeps its own colors.